`get_email_attachment` is the Zoom Mail API operation that gets the specified attachment for an email. The Mail reference of the partner-built Zoom plugin for Claude lists it as the single operation under the Messages.Attachments tag. It is a GET request whose path takes three parameters: `{email}`, `{messageId}` and `{attachmentId}`.

```
GET /emails/mailboxes/{email}/messages/{messageId}/attachments/{attachmentId}
```